Will people rely on one agent for everything, or on several with distinct jobs? Rocket Money's hypothesis favors several: it expects that people will eventually hire a handful of specialized agents, covering the major roles in their life. The person who voiced this expectation was Aaron Dignan, the company's VP of Product & AI, speaking about Rowan, the financial agent that Rocket Money built on Claude.